**`output_config.effort` versus per-message effort on Claude Fable 5.2**

`output_config.effort` sets the effort level, meaning how deeply Claude Fable 5.2 thinks, for a Messages API request. It is the wrong control for a change partway through a conversation if prompt cache hits matter. For that case, leave `output_config.effort` as it is and send a per-message effort message, which has `role: "system"`, to switch levels while cache hits continue. Per-message effort is in beta, and only some platforms offer it, so confirm support on yours first.